**Which platforms are Messages-only for Anthropic SDK tracing?**

*Filling in a compatibility matrix. I need the names.*

Four platforms list the Anthropic SDK's OpenTelemetry tracing for the Messages API alone:

- Amazon Bedrock
- Amazon Bedrock (bedrock-runtime)
- Claude Models on Google Cloud (Google managed)
- Microsoft Foundry

In your matrix, mark the Messages API as Available on all models for each of the four. Managed Agents is not listed for any of them. The remaining three platforms get both columns filled: the Claude API, Claude Platform on AWS, and Claude Models on Google Cloud (Anthropic managed) list SDK tracing as Available for the Messages API and for Managed Agents, again on all models. Keep the two Google Cloud rows separate, because their support differs.